**We don't use the `ant` CLI, and I was told it's required for setting up an agent in Claude Managed Agents. Are we stuck?**

It isn't required. Syncing a file with `ant apply` is one correct approach in Claude Managed Agents (beta), and a guarded setup script is the alternative. "Guarded" means that the script calls `agents.create()` only when no agent ID has been stored yet, for example inside a Python `if agent_id is None:` block.

The script then persists the ID that comes back. Any of these places works:

- a config file
- an environment variable
- a secrets manager

Runtime looks the same as it does with the CLI approach. Every run loads the stored ID and calls `sessions.create()` with it, and no run creates an agent of its own.